A paralegal at a small firm spends her mornings opening PDFs one after another, hunting for clauses and copying dates into a spreadsheet. She wants Claude to work from those documents directly.

The LlamaParse plugin in the Claude marketplace is built for this kind of job. It connects Claude to the LlamaParse service so that Claude can read documents, search them, and pull structured data out of them. The listing sums up its purpose as "Turn your documents into agent-ready context for Claude."

One condition applies before she starts: the plugin requires a LlamaParse account. With an account in place, she adds the plugin from its marketplace page using the "Add to Claude" link.